Not every request in a bulk run comes back with text, as the developer of a car-rental FAQ builder learned. His Ruby importer assumed each item held a reply from Claude and had no branch for anything else.

Reading a Message Batch (Claude API requests submitted as a group) with `results_streaming` in the Claude Ruby SDK yields entries whose `entry.result` has a `type`. It is one of four Symbols: `:succeeded`, `:errored`, `:canceled` or `:expired`. A `case` statement covers them all:

```ruby
client.messages.batches.results_streaming(batch.id).each do |entry|
  result = entry.result
  case result.type
  when :succeeded
    puts "[#{entry.custom_id}] #{result.message.stop_reason}"
  when :errored
    puts "[#{entry.custom_id}] #{result.error.error.type}"
  else # :canceled or :expired
    puts "[#{entry.custom_id}] #{result.type}"
  end
end
```

The first branch looks at `stop_reason` because `:succeeded` also includes refused and cut-off replies.